**Reaching Navan financial and travel data from Claude**

Someone whose financial and travel records are held in Navan may want to look at them and analyze them while working in Claude. The Claude marketplace has an entry for this purpose: the Navan plugin, found at claude.com/marketplace/plugins/navan. According to that entry, the plugin covers both access to a user's Navan data and analysis of it, with Claude as the place where the work is done.